# Review Checklist for Zoom Video SDK for Linux Code

Use these checks when reviewing a C++ bot, based on the warnings in the video-sdk/linux skill of the partner-built Zoom plugin in anthropics/knowledge-work-plugins.

**1. Are full class definitions included?** `zoom_video_sdk_def.h` merely forward-declares classes. The skill includes these headers for the real definitions and notes that forward declarations may change between SDK versions, so verify them each time:

```cpp
#include "zoom_video_sdk/helpers/zoom_video_sdk_user_helper_interface.h"    // IZoomVideoSDKUser full definition
#include "zoom_video_sdk/helpers/zoom_video_sdk_audio_send_rawdata_interface.h"  // Virtual audio classes
#include "zoom_video_sdk/helpers/zoom_video_sdk_video_source_helper_interface.h" // Video source/sender
#include "zoom_video_sdk/zoom_video_sdk_chat_message_interface.h"  // IZoomVideoSDKChatMessage
```

**2. Is the event delegate complete?** A subclass of `IZoomVideoSDKDelegate` has to implement all of the interface's pure virtual methods, about 90 of them, declared in `zoom_video_sdk_delegate_interface.h`. Unused ones take an empty `{}`.

**3. Are the unused callbacks stubbed?** Look for `onAudioLevelChanged`, `onSpokenLanguageChanged`, `onChatPrivilegeChanged` and `onSpotlightVideoChanged`; the file callbacks `onSendFileStatus` and `onReceiveFileStatus`; the share callbacks `onUserShareStatusChanged`, `onShareContentChanged`, `onFailedToStartShare` and `onShareSettingChanged`; and the annotation and network status groups. Live stream, subsession and broadcast add many more. The set varies by SDK version, so the header is the list to compare against.

**4. Does the code use old method names?** In SDK 2.4.12, the skill reports, `message->getSenderUser()` is now `getSendUser()`, and `sender->send()` is `Send()` with a capital S. `info->getSpeaker()` gave way to `getSpeakerName()`, which returns `const zchar_t*` directly. Video status moved to the pipe, as `user->GetVideoPipe()->getVideoStatus()` in place of `user->getVideoStatus()`. Signatures change between versions, so confirm these names in the current headers.